Kenji maintains infrastructure scripts for a video game studio. One setting on an outside-key configuration in the studio's Anthropic organization needs changing, and he worries that leaving the other settings out of his request will wipe them.

It won't. Update External Key, in Anthropic's beta Organization API, performs a partial update of an external key config, and omitted fields are left unchanged. Kenji sends only the field he means to change:

```
POST /v1/organizations/external_keys/{external_key_id}
```

The method is `POST`, and `external_key_id` in the path identifies which config to modify. Because the update is partial, he doesn't have to fetch the full config and resend every value. Whatever he leaves out of the request keeps the value it already had.